**Hosting and auth requirements for a Claude for Legal connector?**

The connector guide in Anthropic's anthropics/claude-for-legal repository (CONNECTORS.md) describes a good legal MCP connector as a remote MCP server reached over HTTPS. An MCP connector here is the server that exposes a provider's tools and data to the Claude for Legal plugins. For authentication, the guide names two options: OAuth or an API key. Two transports are named as well: streamable HTTP or SSE. A legal research vendor building one would therefore host the server remotely behind HTTPS, choose OAuth or API-key auth, and serve it over either streamable HTTP or SSE.